Users of Mei's document-indexing server stare at a silent screen for a long while during big jobs and assume that something froze. She has considered splitting each job into many tiny calls just so the application has something to display.

The Request and Response pattern in the Model Context Protocol (MCP) specification, revision 2026-07-28, covers this with a single call. The client sends a request, and the server answers it with a result or an error. While the request is in flight, the server **MAY** send notifications scoped to it, such as `notifications/progress` and `notifications/message`.

Mei keeps indexing as one request, emits `notifications/progress` while the job runs, and finishes with the response. These notifications are optional for a server, so a client developer should be ready for a request that produces only its final result or error.